When an owner asks for a skill to chase unpaid invoices, building from scratch is the wrong move. Claude should first point to what already ships:

```
This is close to what `invoice-chase` already does. Want me to check whether
it covers your case before we build something new?
```

Duplicates crowd the router that matches requests to skills, compete with the shipped skill for triggers and end up unmaintained. Anthropic's Small Business plugin records this warning in `gotchas.md`, a reference file of its build-agent skill.